**What metadata-only Cowork events still include**

Keeping prompt text, response text, and tool inputs out of Cowork monitoring events does not remove their metadata. The organization's **Content capture** checkboxes and the per-device `otlpContentCapture` key choose content only. A Team or Enterprise organization should expect its OpenTelemetry collector to receive `workspace.host_paths` however those two are set, along with `user.email` when the deployment is first-party.